# Reading text blocks in a remote session transcript

A transcript from the Compliance API's retrieve remote session messages endpoint is not always a word-for-word record of what the user typed or what the assistant received. Each `text` block carries two boolean fields that describe the gap.

The first is `added_as_context`. Claude's apps add some notes for the assistant to a user's message without showing them to the user. When the server recognizes a block as such a note by its exact wording, it withholds the note:

```json
{"type": "text", "text": "", "added_as_context": true, "truncated": false}
```

Because the match rests on wording alone, it does not prove that an app wrote the block. A false value is equally limited: other added text, including some of the apps' notes, is exported in full, so false does not show that the user typed the words. On assistant messages the field is always false.

The second is `truncated`. It is true when the text exceeded the server maximum of approximately 1 MiB, or when the text is Claude Code's placeholder for content too large to store.

For some products, a session is returned as the messages of the user's chat, and text that the product did not show the user is left out. On those sessions `truncated` also marks partial messages, for example ones missing their files, the words before an edit, or app-added wording. A `user` message there can contain a paragraph that is exactly `[…]` in place of omitted words. Some omissions have no mark, and a user can type one, so the field is the thing to read. Even `truncated: false` does not establish that the text is everything the assistant received.